For his monthly cost review, Arjun needs to separate what the stronger model's second opinions cost from what the everyday model spent. He had planned to estimate it from transcript lengths, and he also wondered whether helper processes would need cleaning up afterwards.

Claude Managed Agents (beta header `managed-agents-2026-04-01`) makes estimation unnecessary. An advisor is a more capable model that the working model consults mid-turn, and each consultation runs as a fresh, short-lived platform thread with its own token usage. Arjun can see when each one happened and price it exactly from that advisor thread's usage. Those tokens bill in addition to the working model's. No cleanup is needed, since the advisor thread terminates itself when it delivers its advice, and the next consultation gets a new thread. The consulting thread stays in `running` status the whole time, so consultations are identified by threads whose `agent_name` is `anthropic.advisor`.